**Troubleshooting: environment variables in a Managed Agents spawn script**

These entries apply to self-hosted Claude Managed Agents (beta) when `ant beta:worker poll --on-work ./spawn.sh` claims work and your Bash script launches a sandbox for each session.

**`ANTHROPIC_BASE_URL` is empty in the script.**
The poller sets four variables: `ANTHROPIC_WORK_ID`, `ANTHROPIC_ENVIRONMENT_ID`, `ANTHROPIC_SESSION_ID`, and `ANTHROPIC_ENVIRONMENT_KEY`. The base URL isn't one of them. To have it reach the script, set it on the host where the poller runs.

**The worker exits with an error that names the environment key.**
A worker with no usable secret and no environment key exits this way, as does an older worker. Don't respond by passing the key in. It remains on the host, and the worker in the sandbox authenticates with the work item's secret, which Anthropic issues for that session. Confirm that the poller host has `jq` and that the script reads the JSON on standard input:

```bash
ANTHROPIC_WORK_SECRET="$(jq -r '.secret // empty')"
export ANTHROPIC_WORK_SECRET
```

An `ant` CLI worker needs version 1.32.0 or later to run on the secret alone, and 1.33.0 or later to use memory stores.

**The environment key is visible inside the sandbox.**
Check whether the launcher copies the script's whole environment, especially if you replaced `docker run --rm` with another command. Restrict it to these five variables, which the Docker form passes one by one with `-e`:

- `ANTHROPIC_SESSION_ID`
- `ANTHROPIC_WORK_ID`
- `ANTHROPIC_ENVIRONMENT_ID`
- `ANTHROPIC_BASE_URL`
- `ANTHROPIC_WORK_SECRET`